Every Friday, a platform engineer diffs her team's Claude Code settings files by hand to spot edits. She would rather have each edit written down as it happens.

A `ConfigChange` command hook does this. Claude Code runs it when a configuration file changes during a session and passes JSON about the event on stdin. With no matcher, it isn't limited to one configuration source:

```json
{
  "hooks": {
    "ConfigChange": [
      {
        "hooks": [
          {
            "type": "command",
            "command": "${CLAUDE_PROJECT_DIR}/.claude/hooks/audit-config-change.sh",
            "args": []
          }
        ]
      }
    ]
  }
}
```

She writes `audit-config-change.sh` herself to record that input for security auditing. The record has gaps. Some changes never run these hooks, including server-managed settings updates and rules saved with `/permissions` in the session that saved them.